Appending each text delta to a string is the obvious way to reassemble a streamed Claude reply in Java, but it is work that the Anthropic Java SDK already does. A delta is one fragment of the response, and a helper in `com.anthropic.helpers` reconstructs the whole message from the events that carry those fragments. That helper comes in two forms: `MessageAccumulator` for streams from `client.messages()`, and `BetaMessageAccumulator` for streams from the beta client, `client.beta().messages()`.

```java
import com.anthropic.helpers.MessageAccumulator;

MessageAccumulator accumulator = MessageAccumulator.create();
```